A publisher wants readers to ask questions about a full-length novel inside an app, but in early tests users stare at an empty screen for too long before the answer begins. The product lead asks whether any published numbers show how much faster this could get.

Anthropic's prompt caching announcement includes such a case. Prompt caching stores frequently used context between API calls, and in the "chat with a book" example the prompt was a 100,000-token cached prompt. Time to first token, the wait before the response starts, dropped from 11.5s without caching to 2.4s with caching, a 79% reduction. Cost fell by 90%. These are Anthropic's figures from the article announcing the public beta for Claude 3.5 Sonnet, Claude 3 Opus and Claude 3 Haiku. For the publisher, the novel is the long context to cache.